**The one-word tagger and its off switch**

Every listing on a secondhand clothing app gets a single category tag from Claude Sonnet 5.5. Because the answer is one word, the developer wrote the request so that the model responds without reasoning first. Now a ticket says to bump the model to the newest Sonnet.

That request needs attention before the switch. Claude Sonnet 5.6 (`claude-sonnet-5-6`) shipped on December 21, 2026 with thinking, the reasoning that Claude does before it answers, always on. Turning thinking off was named as one of the ways that code written for Claude Sonnet 5.5 can break on Claude Sonnet 5.6.

The developer should find every place where the tagger disables thinking, remove that dependence, and work through the Claude Sonnet 5.6 migration checklist before changing the model ID in production.